A bundle in Claude Tag is the set of connectors, domains, repositories, plugins, and instructions that Claude uses in the Slack workspaces and channels the bundle applies to. Bundles are managed in the admin settings at `claude.ai/admin-settings/claude-tag`. To add a new connector, plugin, or skill, use the **Claude's connectors** and **Skills and plugins** tabs there.